A project coordinator is about to save her first Claude skill for setting up Notion projects. Out of habit she has typed "Notion Project Setup" for the folder and skill.md for the file, and she wonders whether the spelling matters. According to Anthropic's "The Complete Guide to Building Skills for Claude", both names break its critical rules.

The main file must be named exactly SKILL.md. The name is case-sensitive, and variations such as SKILL.MD or skill.md are not accepted. The folder must use kebab-case, meaning lowercase words joined by hyphens, so the guide's accepted form is notion-project-setup. It rejects spaces (Notion Project Setup), underscores (notion_project_setup) and capitals (NotionProjectSetup). She renames the folder notion-project-setup and the file SKILL.md.